**Q: Am I right that a system message among a deployment's initial events can only carry text, with no images or documents? I'm using the Anthropic Terraform provider.**

Yes. In the `anthropic_beta_deployment` resource, `initial_events.system_message` has a `content` list of system content blocks to append, and those blocks are text-only. Every block requires a `text` object, and the `text` string inside that object holds the actual content.

```terraform
initial_events = [
  {
    system_message = {
      content = [
        {
          text = { text = "Write reports in markdown." }
        },
      ]
    }
  },
]
```

The `document` and `image` block attributes appear under `user_message` content, which is a separate event attribute in `initial_events`, the list of events sent to each session immediately after it is created.